Zero data retention, shortened to ZDR, is a data handling status for which Claude's Messages API is eligible. What qualifies is the ordinary case: standard API calls to `/v1/messages` that generate Claude responses. The eligibility comes with a condition, because restrictions apply to the group of models called Covered Models. A call can therefore be entirely standard in shape and still fall under ZDR restrictions when the model that it names is a Covered Model.